**Q: My understanding is that Tidio picked its AI vendor mostly on safety and reliability. Is that accurate, and how do they keep the bot from saying something harmful?**

That's accurate: Anthropic's customer story says safety and reliability were Tidio's main concerns when selecting an AI partner. Tidio CTO Marcin Gwizdała said that Claude "consistently follows instructions and adheres to prompts better than alternatives we tested," without naming a Claude version. He also said that Claude's built-in safety guardrails make it extremely difficult to jailbreak. Tidio adds its own security layers on top, and Gwizdała said the combination made the company confident that Lyro, its Claude-powered agent, won't generate harmful or inappropriate responses to customers.